An investment firm's compliance archive receives the prompts and responses from its use of Claude by one of two routes. One is the cloud logging that the firm has, and the other, offered on Enterprise plans, is Anthropic's Compliance API. This arrangement falls under the control "Everything is recorded," which Anthropic describes in the guide "The AI investment firm."